**Who does what to keep Salesforce working in Claude Desktop**

Keeping Claude Desktop's access to Salesforce records after Salesforce retires its beta server on March 8, 2027 takes work in three places. In the Salesforce org, an admin repeats the whole preparation and obtains a fresh Consumer Key. In the Enterprise Admin Console or managed configuration, both the marketplace entry and the MCP server entry get their current values, as do copies in group permission policies. On each device, the user adds the new Salesforce plugin and connects it. Together these make up the move off the `headless-360` beta.